The logs of a grain cooperative's settlement agent show a puzzling order of events. Claude requests a moisture test for a delivery, looks up the contract, and then calls the tool that pays the farmer, all before the test result arrives.

This can happen with async tools on the Claude API, where a tool's result may come much later in the conversation than its call. Claude doesn't stop for a running call. It keeps working, so it can call a risky tool before the approval or check behind it has passed.

The cooperative should enforce the order in its own code. The payment function refuses the call until the application's records, filled by the testing system itself, show that the check passed. A refusal goes back to Claude as `status: "failed"` in the call's `tool_result` block.